`managed-agents-2026-04-01` is the beta header that scheduled deployments in Claude Managed Agents require. A scheduled deployment runs an agent on a recurring cron schedule. Developers who use the SDK don't need to add the header themselves for these resources, because it is set automatically on `client.beta.deployments.*` and `client.beta.deployment_runs.*` calls. A raw HTTP request carries it explicitly:

```
anthropic-beta: managed-agents-2026-04-01
```